Starting a video session with the Zoom Video SDK UI Toolkit takes a container and a config object, passed to `joinSession`. Closing it takes only the container, passed to `closeSession`. Code that reacts when a session is joined or closed hands a callback to `onSessionJoined` or `onSessionClosed`, and each has an off counterpart, `offSessionJoined(callback)` and `offSessionClosed(callback)`. These calls appear in the API reference within `ui-toolkit/web`, a skill of the Zoom plugin in anthropics/knowledge-work-plugins.

```javascript
uitoolkit.joinSession(container, config);

uitoolkit.onSessionJoined(() => {
  console.log("Session joined");
});

uitoolkit.onSessionClosed(() => {
  console.log("Session closed");
});
```